**How to Fill In the Domain Index and Naming Rules of Anthropic's Warehouse Skill Template**

A data team adapting the analytics skill template from Anthropic's June 3, 2026 article "How Anthropic enables self-service data analytics with Claude" replaces bracketed placeholders with its own names. The steps below cover the domain index and the naming rules in the template's closing part, "PART 3: DATA REFERENCES & RESOURCES," whose two sections are Knowledge Base Navigation and a Troubleshooting Guide.

1. **Write one navigation entry for each business domain.** The template anticipates a few dozen entries altogether.

2. **Point each entry at its reference file.** File names follow `references/[domain].md`, as in the template's second entry:

```markdown
### [Domain B] → `references/[domain_b].md`
- **Use for**: [...]
```

3. **Add the detail an entry can carry.** The "Use for" line gives the kinds of questions the domain answers. "Key tables" lists its main tables, and "Dashboards" names a catalog file on the pattern `references/[domain]_dashboards.json`.

4. **Record field versions under "Field Naming Gotchas."** This heading in the Troubleshooting Guide gathers hard-won rules of one line each. The placeholder example tells the agent to use `[field_x_v2]` NOT `[field_x]`.

5. **Resolve lookalike tables.** Where two similarly named tables report one metric at different grains (levels of detail), write a line saying which one to use.

6. **Name the canonical source.** When two sources both look plausible for the headline metric, state which of them is canonical.

7. **Keep extending the list.** Beyond those three kinds, the template leaves room for roughly a dozen further one-liners.